A developer who builds a product on the Claude API may want each customer to cover their own Claude consumption. When customers pay for what they use in the product from their own Claude organizations, the feature at work is Linked billing, currently in beta. Linking can't be the first step. The product must already exist as an OAuth app, which the developer sets up once in the Claude Console ahead of any customer link.